A graduate student writing her first tutorial notebook has goals like "learn about agents" and wants a firmer pattern for phrasing them. The introduction template in the cookbook-audit style guide of the anthropics/claude-cookbooks repository supplies one. Learning objectives go under a fixed bold heading, and each bullet combines an action verb, a specific capability and a context or constraint. A fourth point, for an advanced outcome, is optional. The template then closes with 1-2 sentences on how the pattern extends to other use cases.

```
**By the end of this cookbook, you'll be able to:**
- [Action verb] [specific capability] [context/constraint]
- [Action verb] [specific capability] [context/constraint]
- [Action verb] [specific capability] [context/constraint]
- [Optional 4th point for advanced outcome]

[1-2 sentences: How this pattern extends to other use cases]
```

She rewrites each vague goal so that it fills all three slots.